**Q: We're consolidating lots of in-progress chats onto Claude Mythos 5.2. Which ones will arrive with their reasoning intact?**

Most of them. Claude Mythos 5.2 and Claude Fable 5.2 behave the same as switch targets. They read thinking blocks (the reasoning you send back from earlier turns) produced by Fable and Mythos 5.2, 5.1, and 5, Claude Opus 5.5, Opus 5, Sonnet 5.5, and Haiku 5.5. Like every Claude model, they also read blocks from Opus 4.8, Sonnet 5, Haiku 4.5, and earlier Opus, Sonnet, and Haiku models.

Chats from Claude Opus 5.6 or Claude Sonnet 5.6 are the ones to watch, since neither 5.2 model can read those blocks. Send the full history anyway. The API drops the unreadable blocks for that request without an error and doesn't bill them.